**Code review: team configuration after the move to Claude Code 2.1.337**

This review compares a pull request with the changes that Claude Code 2.1.337 made on December 4, 2026.

**Skill frontmatter**

```yaml
background: false
```

Approved. The release added "Run in background" for a running skill in Desktop, cloud and Remote Control sessions, except on third-party providers. This line keeps the skill in the conversation, which matches the author's note that the skill should stay there.

**Nightly script**

```sh
export CLAUDE_CODE_DISABLE_UNCHECKED_ACTIONS_ERROR=1
claude -p "summarize the failing tests"
```

Please justify the first line. Version 2.1.337 made `claude -p` and SDK runs end with `is_error: true` and exit 1 when auto mode could not check an action. The variable opts out of that behavior, so the script gives up this failure signal. Remove the export if the job should fail on an unchecked action.

**MCP settings**

The pull request description says that leaving Claude Code's own Artifacts server out of `allowedMcpServers` blocks it. That stopped being true in 2.1.337, which changed `allowedMcpServers` to no longer block that server. Use `deniedMcpServers` or the organization's Artifacts setting, both of which still blocked it.

**Hook proposal**

The description proposes a hook that skips its checks for any MCP server marked `built_in`. The release added `built_in` to the MCP server details that hooks receive, and Claude Desktop sets it on its own servers. Some of those servers run commands or control the computer, so the mark does not show that a server is limited in what it can do. Please reconsider the blanket skip.